**Automatic caching: the top-level `cache_control` field**

Automatic caching is the easiest way to turn on prompt caching in the Claude Messages API. It takes one `"cache_control": {"type": "ephemeral"}` field at the top level of the request body, shown here with the Python SDK:

```python
import anthropic

client = anthropic.Anthropic()
response = client.messages.create(
    model="claude-opus-5-6",
    max_tokens=1024,
    cache_control={"type": "ephemeral"},
    system="<long, reusable instructions>",
    messages=[{"role": "user", "content": "Summarize chapter one."}],
)
```

The other route is explicit cache breakpoints, where at least one `cache_control` sits on an individual content block. A prompt can define up to 4 breakpoints.